**Best practices for an agent `description`**

For the `description` field, which defines when a Claude Code plugin agent is triggered, the plugin-dev agent-development skill sets out several best practices. The prose summary should name 2-4 trigger scenarios. It should cover proactive triggering, where the assistant invokes the agent itself, and reactive triggering, where the user requests it. It should also cover different phrasings of the same intent and be specific about when not to use the agent.